**Worked example: following the XML through one question to a Claude agent**

The LangChain XML agent in the Claude Cookbook tutorial of March 14, 2024 (Python, langchain 0.1.11, model name `claude-opus-5-5`) has one tool, `arxiv_search`, which returns text from arXiv papers. A run begins on `agent_executor`, the `AgentExecutor` object that holds the agent and its tools:

```python
user_msg = "can you tell me about llama 2?"
out = agent_executor.invoke({"input": user_msg, "chat_history": ""})
```

**The call.** According to the tutorial, Anthropic models are trained on XML tags and request a tool as `<tool>{tool name}</tool>` followed by `<tool_input>{tool input}</tool_input>`. The `hwchase17/xml-agent-convo` prompt asks for the same two tags. In the logged run, the tool was `arxiv_search` and the input was `llama 2`.

**The stop.** The chain includes `llm.bind(stop=["</tool_input>", "</final_answer>"])`, which gives the LLM its stopping points. `XMLAgentOutputParser`, from `langchain.agents.output_parsers`, then parses what was generated.

**The observation.** The prompt tells the model to expect results inside `<observation></observation>`. Tool information travels in the `agent_scratchpad`, and this function converts every `(action, observation)` pair to XML and appends it to one string:

```python
def convert_intermediate_steps(intermediate_steps):
    log = ""
    for action, observation in intermediate_steps:
        log += (
            f"<tool>{action.tool}</tool><tool_input>{action.tool_input}"
            f"</tool_input><observation>{observation}</observation>"
        )
    return log
```

For this question, the scratchpad therefore reads `<tool>arxiv_search</tool><tool_input>llama 2</tool_input><observation>`, then the retrieved paper text, then `</observation>`.

**The answer.** Once finished, the model is instructed to put its reply between `<final_answer></final_answer>` tags, and `</final_answer>` is the second stop string. The application reads the reply with `print(out["output"])`.